**What order do Managed Agents sessions come back in on Amazon Bedrock? I thought it was by last update, and I'd like oldest first.**

The sort key is creation time, not update time. The beta List Sessions endpoint for Amazon Bedrock (`GET /anthropic/v1/sessions`) orders results by `created_at`. The `order` query parameter controls the direction and accepts `asc` or `desc`. Its default is `desc`, which puts the newest sessions first. To start with the oldest sessions, ask for ascending order:

```
GET /anthropic/v1/sessions?order=asc
```

Each session in the response also includes an `updated_at` field, but `order` sets the direction of the `created_at` sort.